SEP-1024 (created 2025-07-22) governs how a Model Context Protocol (MCP) client with one-click local server configuration handles approval. The client MUST require explicit approval through an affirmative action, for example a button click or a checkbox. It MUST give the user an option to cancel the installation. It MUST NOT go ahead when consent is denied, and the same holds when consent is simply not provided. SEP-1024 is Final, and the current MCP specification is authoritative for present requirements.